**Finding the details of a running task in Claude Code Stop hook input**

Which details a Claude Code `Stop` hook sees for an in-flight task depends on the task's `type`. For a `workflow`, the workflow's name is in `name`. For a `subagent`, the subagent type name is in `agent_type`. The MCP server and tool names, `server` and `tool`, are limited to `monitor` and `MCP task` entries. A command line of up to 1000 characters, `command`, accompanies only `shell` tasks and those `monitor` tasks that run a command. All of these belong to entries of the `background_tasks` array.

```json
{ "id": "task-001", "type": "shell", "status": "running", "description": "tail logs", "command": "tail -f /var/log/syslog" }
```